**I'd like to try Claude from a small PHP script. Which package do I pull in, and is there anything else to install with it?**

The Anthropic PHP SDK is the Composer package `anthropic-ai/sdk`, and the quickstart installs it alongside Guzzle 7 in a single command:

```bash
mkdir claude-quickstart && cd claude-quickstart
composer require "anthropic-ai/sdk" "guzzlehttp/guzzle:^7"
```

At the top of your script, load the installed packages through the autoload file, then create the client:

```php
<?php
require 'vendor/autoload.php';

use Anthropic\Client;

$client = new Client();
```

If you named the file `quickstart.php`, run it with `php quickstart.php`. Authenticate beforehand, either by setting the `ANTHROPIC_API_KEY` environment variable or by signing in with the `ant` CLI through `ant auth login`.